# Specification: a local check for the `fallbacks` value

Several 400 `invalid_request_error` responses from server-side fallback (beta `server-side-fallback-2026-07-01`; it retries a refused request on another model) can be caught before a request reaches the Claude API. This plain Python function encodes those rules. Its `allowed` argument holds `allowed_fallback_models` from `GET /v1/models/{model}`, retrieved with the beta.

```python
FIELDS = {"model", "max_tokens", "output_config", "speed", "thinking"}

def check(model, fallbacks, allowed):
    if fallbacks == "default":
        return
    assert isinstance(fallbacks, list)
    assert len(fallbacks) <= 3
    names = [e["model"] for e in fallbacks]
    assert len(names) == len(set(names))
    for e in fallbacks:
        assert e["model"] != model and e["model"] in allowed
        assert set(e) <= FIELDS
        assert e.get("thinking", {}).get("type") != "between_tools"
```

| Rule | API error that it prevents |
|---|---|
| `"default"` or a list only | `fallbacks: Input should be a valid array` |
| Three entries at most | `List should have at most 3 items after validation` |
| No repeats | `duplicates an earlier entry in the fallback chain` |
| Permitted model, never the requested one | `is not a valid fallback target for` |
| Five fields only | `is not a supported field` |
| No `between_tools` on an entry | `cannot be set on a fallback entry` |

**Known gaps.** The API rejects entries that *resolve* to the same model, and this code compares only strings. A model that you can't access is also an invalid target. `"default"` fails under the older `server-side-fallback-2026-06-01` beta. Finally, the function can't tell whether the request remains valid for a fallback model once an entry's settings apply. The API reports that as `the effective fallback request for '{entry}' is invalid`, and its `{reason}` says how to change the field.

For `between_tools`, use the request's top-level `thinking` or choose another type for the entry.